When a colleague left a catering company, the remaining developer cleaned up a trial deployment that linked Claude to the kitchen's ordering server. She revoked the token that the trial had used and assumed that everything it had registered went away with it.

It did not. On an MCP tunnel in Claude Enterprise, Anthropic verifies the company's proxy against the tunnel's certificate authority (CA) certificates. Once added, a CA stays trusted after the token that added it is revoked. The trust lasts until an Owner (an Owner or Primary Owner of the organization) revokes the CA itself.

Her next step is to open the tunnel's page in **Organization settings > Tunnels**, find the leftover CA under **Certificates**, and ask an Owner to follow the "Revoke an unused certificate" procedure. That procedure first rules out an old CA that an install still serves.